**`~/.zshrc` and `~/.bashrc`: adding Claude Code to PATH**

`~/.zshrc` holds the Claude Code PATH line for Zsh, the macOS default shell:

```bash
printf '\nexport PATH="$HOME/.local/bin:$PATH"\n' >> ~/.zshrc
source ~/.zshrc
```

The `printf` command saves the line and prints nothing when it works. `source` applies it to the current window; closing and reopening the terminal is an alternative. Bash on Linux uses `~/.bashrc` in both commands. In fish, Nushell, and other shells, add `~/.local/bin` with that shell's own configuration syntax and restart the terminal. The fix is permanent, so apply it once and verify with `claude --version`.